Each week an office manager at an architecture practice skims product updates and forwards them to whoever should read them. She comes across a notice about what certain keys are no longer allowed to do and has to decide who it is meant for.

Anthropic's Claude changelog labels the entry for her. The December 16, 2026 change, which limited Console API keys to viewing and testing telemetry destinations (the places telemetry data is sent), is filed under the department "IT and admins" and the account type "API". She sends it to the firm's IT administrator with the practical point: API keys, Admin API keys included, can no longer add, change or delete a destination. Those changes now go through OpenTelemetry settings in the Console, an admin sign-in to the ant CLI, or a service account's `org:admin` token.